**Where the URLs that `web_fetch` may fetch come from**

Finding out which sources may supply URLs for an agent's `web_fetch` tool comes down to one read-only value in the Anthropic Terraform provider. A null there means that nothing was set and that every source is allowed. The schema describes the attribute as "always in the object form." The `anthropic_beta_agents` data source returns it inside the `web_fetch` config of `agent_toolset_20260401`, under the name `url_sources`.

```text
items.tools.agent_toolset_20260401.configs.web_fetch.url_sources
```